**How anonymous voice surveys give small employers a feedback channel**

Larger companies rely on HR teams to hear from their people. Most of the business owners served by Pacific Community Ventures (PCV), a mission-driven community lender, run small businesses and have no such team. Anthropic's case study on PCV describes how the lender uses worker surveys to supply some of what is missing.

The method rests on anonymity. Workers will say things to an anonymous survey that they would never say to their boss, the case study observes. PCV gathers those answers with AIKKA, its voice survey tool, which lets respondents speak for up to five minutes at a time in their native language. An engine transcribes each response, and Claude, which AIKKA runs as Claude Opus through the API, tags it for sentiment, emotion and theme. PCV then strips out the names and packages the responses as feedback loops about retention and satisfaction. A feedback loop here means that what workers report goes back to the owners in a form they can act on.

Reach is the other ingredient. PCV had faced a tradeoff between multiple-choice surveys, which covered hundreds of clients but reduced answers to checkboxes, and one-on-one conversations, which captured depth from only a handful. With Claude as the engine, a single nationwide survey collected answers from close to 300 workers, compared with the 12 people in a focus group the same team had run two years earlier. That result reflected a broader shift, since the team's qualitative research as a whole had grown to 10x or more of its former scale. The surveys run as part of PCV's national Good Jobs Community of Practice program among small business owners and their workers.